When Claude Code edits files by running shell commands through its Bash tool, the tool's result can show what was altered. Release 2.1.269 added a diff of the files a Bash command changed to the Bash tool result, for the case where the Bash tool handles file edits. The setting that controls this behavior is named `bashEditDiffEnabled`.